Markdown format is the human-readable output option for MCP tools in the mcp-builder skill's Node/TypeScript server guide, found in the anthropics/skills repository. The guide gives five rules for it: use headers, lists and formatting for clarity; convert timestamps to a human-readable format; show display names with IDs in parentheses; omit verbose metadata; and group related information logically. It covers v1 of `@modelcontextprotocol/sdk` and is meant only for projects that already depend on v1.